While adding sandboxing to an internal Windows tool, a platform developer sees a warning that nobody could tell whether one sensitive path is shut to the sandbox.

The profile read grant of Anthropic Sandbox Runtime (srt), Windows support in alpha, makes parts of the user profile readable and denies excluded paths. It reports `unverifiable` for an exclusion whose deny cannot be written and which could not be examined. Each item gives a `cause` (the user may not read the access list, the sandbox account is not known, the path is not on a local drive, or the look failed) and `callerReads`, whether the user can read its content.

One the user can read without seeing its access list is treated as readable to sandboxed commands and reported with the `unprotected` ones, exclusions the sandbox account can read. A session starts either way, and `getWindowsProfileReadWarnings()` returns `profile_exclusion_unverifiable`.